**Troubleshooting refusals and stops in Claude Code 2.1.329**

Several actions that are blocked or cut short in Claude Code 2.1.329 follow from deliberate changes in that release. Each symptom below is matched to its cause.

**A git command that discards changes is blocked in auto mode.** Auto mode was changed to run `git status` less often, which shortens the wait for most requests in large repositories. A command that discards changes may therefore be blocked until the working tree is checked.

**A pull request review stops without reviewing.** Both `/code-review <pr number> --fix` and `/code-review` given a pull request URL stop when `gh pr diff` is refused or fails. With no target, `/code-review` on most models covers the whole branch against the default branch, and the bug that lost the diff on multi-commit branches was fixed.

**A Code Mode script cannot read a range of lines.** Code Mode, where a script makes tool calls, refuses a line range over 256 MiB because the read could use gigabytes of memory. Declaring its own `log`, `preview` or `sleep` is no longer a reason for a script to be refused.

**Computer use on macOS declines an action or abandons a launch.** Newer safety rules refuse some actions and give some apps less access. An app launch still unfinished after 30 seconds is given up.

**A `max_tokens` error is not retried.** Version 2.1.329 removed the retry, added in 2.1.326, at the limit named in the error. Behind a gateway whose model takes fewer output tokens, the advice was to set `CLAUDE_CODE_MAX_OUTPUT_TOKENS` to that limit. Version 2.1.330 reverted the removal.